Priya runs fundraising at a food bank with no analyst on staff. Before each board meeting she has to make sense of donor records, get the right figures out of a database, chart them, and be sure she isn't presenting a mistake. She wants a partner for that whole sequence.

Anthropic's Data Analyst plugin, in the GitHub repository anthropics/knowledge-work-plugins, is meant for that role. Its README says the plugin "transforms Claude into a data analyst collaborator." It names five kinds of help: exploring datasets, writing optimized SQL, building visualizations, creating interactive dashboards, and validating analyses before they are shared with stakeholders. Priya's routine maps onto these directly, from a first look at the donor tables to a final check before the board, her stakeholders, sees the results.